# Questions and answers: who directs the work in a Claude Managed Agents multiagent session

**Why involve more than one agent?**
Multiagent orchestration, a beta feature of Claude Managed Agents, lets one agent coordinate with others in a single session to finish complex work. Every agent keeps an isolated context, and agents can act in parallel. This helps raise output quality and may also get the work done sooner.

**Who decides the next step when subagents are used?**
The delegating agent does. Subagents are the agents that it assigns tasks to, and it chooses what happens after each report.

**Can I watch a subagent work?**
Yes. A subagent works in a session thread of its own, and you can list and stream those threads. The thread lasts until you archive it, which allows the delegating agent to send more messages later.

**Who passes information along in a dynamic workflow?**
The program does. A dynamic workflow is a program that Claude writes to orchestrate agents. Context and results travel programmatically between the agents, without Claude stepping in directly.

**What does the main session thread do while a workflow runs?**
It stays free to communicate with the user. It can also check in on one workflow or on several that are running, and report their progress.

**How long does the session's transcript last?**
It persists until you delete it, because sessions are stateful resources. Multiagent orchestration is not eligible for Zero Data Retention (ZDR), apart from self-hosted Managed Agents under Legacy ZDR.